The async tools feature of the Claude Messages API splits the answer to a tool call into two parts. The application first replies at once with a `tool_result` block marked `status: "running"`, which lets Claude carry on with the conversation. Once the work is done, the application sends a second `tool_result` block for the same call, and that block holds the real outcome. For a package build, the first reply could say that the job has started, and the second could report whether the build passed.